When a ski resort closes its winter season, the owner retires the "Winter 25" label in claude.ai. The developer behind the resort's internal dashboard fears that older Claude projects will turn up blank and that a rerun of the labeling script will fail on them.

Neither happens. These labels are project tags, each a tag key with a value, which the Claude Admin API manages in beta with the header `ce-project-tags-2026-10-09`. Archiving a tag key or a value leaves every project as it was. `GET /projects/{claude_project_id}/tags`, under `https://api.anthropic.com/v1/organizations/apps`, still returns the tag.

Rerunning the script is safe for those projects too. A request that sends a value the project already has makes no change and always succeeds, whether the value or the whole tag key is archived. This covers only projects that hold the value already; an archived value can't go onto any other project.